# Shared setup, shared failures

A Claude Code project hands related tasks to parallel threads, each a session that Claude starts from one ongoing project conversation. The feature is in public beta on Pro, Max, Ultra, Team, and Enterprise plans. Since the threads draw on common setup, one fault in it can show up many times.

Some faults name themselves. If the Claude GitHub App is missing from a repository, suspended, or not linked to the GitHub account you connected, you see "Couldn't start the session — Claude doesn't have GitHub access to this project's repository" before the thread starts. "The project's environment was removed" calls for choosing a different environment in **Project settings > Environment**, a change that applies to new threads. "Setup script failed" is resolved by fixing the script in the environment and then asking Claude in the project conversation to run the task in a new thread, so that the script runs again.

Other faults are visible only as a pattern. Several threads return with a wrong assumption, with a workaround for access they lacked, or with the word "blocked". The usual explanation is one gap in the project's setup, so treating each task as separately broken misreads the situation. Diagnosis comes first. Ask Claude in the conversation to list, for every open thread, what it asked the thread to do, what the thread assumed or couldn't reach, and what it's waiting on. Claude reads every thread and answers in the conversation, which shows which threads are sound.

The repair is then made a single time, in the project instructions or in the environment. One thread goes out first, and the remaining work follows afterward as new threads.